**How do I list, inspect and retire environments in Python?**

*Also, is archiving just a softer word for deleting?*

They are separate operations. The Python SDK handles Claude Managed Agents (beta) environments, the sandbox configurations that sessions run on, through `client.beta.environments`:

```python
# List environments
environments = client.beta.environments.list()

# Retrieve a specific environment
env = client.beta.environments.retrieve(environment.id)

# Archive an environment
client.beta.environments.archive(environment.id)

# Delete an environment
client.beta.environments.delete(environment.id)
```

`list()` returns your environments, while `retrieve`, `archive` and `delete` each take an environment ID. Archiving turns the environment read-only and closes it to new sessions, so you can't start further sessions on it. Deleting has its own `delete` method.